**Decision Guide: Starting a Diagram with the Lucid Connector**

The Lucid connector, found in the Claude marketplace under the line "Ideate, diagram, and align teams," lets Claude produce foundational Lucidchart diagrams straight from a chat. Its listing gives tool names without individual descriptions, so this guide matches each starting point to the tool whose name fits it.

**Do you know which type of diagram you want?** Four types have their own tool:
- An entity-relationship diagram (ERD): `lucid_create_erd`
- A mind map: `lucid_create_mind_map`
- An organizational chart: `lucid_create_org_chart`
- A sequence diagram: `lucid_create_sequence_diagram`

**Do you already have the content in another form?** Three tools are named for an input. For Mermaid, a text syntax for describing diagrams, there is `lucid_create_diagram_from_mermaid`. For a specification, there is `lucid_create_diagram_from_specification`. For an SVG, a vector image format, there is `lucid_convert_svg_to_diagram`.

**Do you need a document to work in first?** An empty start corresponds to `lucid_create_blank_document`, and a template start corresponds to `lucid_create_document_from_template`. When the concern is an existing document's style, the relevant name is `lucid_copy_document_style`.

**Do you need to organize or check what is there?** The folder tools are `lucid_create_folder` and `lucid_list_folder_contents`, and document details come under `lucid_get_document_metadata`.

As an example, a user who wants a reporting structure drawn stops at the first question, where `lucid_create_org_chart` matches. A user who arrives with Mermaid text matches the second question instead.